# Decision guide: can the Claude API add this User to this RBAC Group?

Add RBAC Group Member is the beta Claude API endpoint for adding a User to an RBAC Group. Three questions settle whether it fits a given case.

**Is the organization a Claude Enterprise organization?** The RBAC Groups API is restricted to Claude Enterprise organizations, and Add RBAC Group Member is part of that API. For any other organization, the answer is no and the remaining questions do not apply.

**What is the group's source type?** A group with source type `"scim"` was provisioned by an identity provider. Its membership cannot be modified through the API, which rules out this endpoint for that group even inside a Claude Enterprise organization.

**Are both IDs known?** The call needs the RBAC Group's ID, supplied as the string path parameter `rbac_group_id`, and the User's ID, supplied as the string body parameter `user_id`.

When the organization is on Claude Enterprise, the group is not a `"scim"` group, and both IDs are in hand, send `POST /v1/organizations/rbac_groups/{rbac_group_id}/members` with a body such as:

```json
{"user_id": "user_01WxYzAbCdEfGhJkMnPqRsTu"}
```

Meeting these conditions does not guarantee success. The request can still fail with HTTP 400 and the code `rbac_group_grants_owner_access` or `rbac_group_owner_access_unconfirmed`, or with HTTP 403 and the code `sandbox_egress_restricted`, each found in `error.details.error_code` of the response body. The general HTTP errors that any method can return remain possible too.